**How the Claude API bills thinking**

Thinking lets Claude reason through a problem before it answers. The Claude API has no special price for it. Each token spent reasoning is charged as an output token at the model's ordinary output rate, and that holds whether the response reveals the reasoning or not. When the response carries a summary of the thinking, the work of writing that summary is free.

The `display` setting, which controls how much of the thinking a caller sees, therefore affects presentation only. Every `display` value leads to the same bill, and a developer who hides the text pays exactly what a developer who shows it pays.

Reasoning can be charged again later in a conversation. The response holds it in thinking blocks, and a block from an earlier turn that remains in the context is billed as input tokens. Its size is measured by the full thinking, even when the developer only ever saw a short summary. Models differ in which earlier blocks they keep, and any block that the API strips or drops costs nothing.

The API also makes an addition of its own: whenever thinking is active, it adds a system prompt that supports the feature.

Thinking has stable status on these platforms:

- Claude API
- Amazon Bedrock, including bedrock-runtime
- Claude Platform on AWS
- Claude Models on Google Cloud, both Anthropic managed and Google managed
- Microsoft Foundry

The feature is eligible for zero data retention (ZDR), and restrictions apply to Covered Models.